Print statements surround every Claude call in a language-tutoring app, added so the developer could see what went in and what came back. New code paths keep missing them, and last week a student's complaint about a confusing grammar explanation couldn't be traced to any prompt.

The app calls Claude through Amazon Bedrock's `bedrock-runtime` endpoint, so Bedrock's invocation logging service does this job. It logs the prompts and completions associated with the account's usage, meaning both the text sent to Claude and the text Claude returned. The service is provided by Bedrock and has to be turned on. Enabling it does not give AWS or Anthropic any access to the content. Anthropic recommends logging activity on at least a 30-day rolling basis.